# Puzzle: put a scrambled Claude agent loop back in order

Four fragments from the body of a Python agentic loop for the Claude API have been shuffled. An agentic loop runs the tools that Claude requests and returns their results until Claude stops requesting them. Assume that `client = anthropic.Anthropic()`, the `tools` array, the `messages` list and a first `response` already exist.

```python
# A
response = client.messages.create(
    model="claude-opus-5-6",
    max_tokens=1024,
    tools=tools,
    messages=messages,
)

# B
messages.append({"role": "user", "content": tool_results})

# C
tool_results = []
for block in response.content:
    if block.type == "tool_use":
        result = run_tool(block.name, block.input)
        tool_results.append({"type": "tool_result", "tool_use_id": block.id, "content": json.dumps(result)})

# D
messages.append({"role": "assistant", "content": response.content})
```

**Solution: C, D, B, A, all indented under `while response.stop_reason == "tool_use":`.**

C opens the pass by locating the `tool_use` blocks (Claude's tool requests) and running each one. Its first line, `tool_results = []`, belongs inside the loop, so each pass starts with an empty list. D records Claude's turn, and B follows with the user message that answers it. A comes last and overwrites `response`, which the `while` condition tests next. Notice that A sends `tools=tools` and `messages=messages` just as the first request did.

The `run_tool` function in C is a single dispatcher for every tool. Anthropic's tool-using agent tutorial hardcodes its results:

```python
def run_tool(name, tool_input):
    if name == "create_calendar_event":
        return {"event_id": "evt_123", "status": "created", "title": tool_input["title"]}
    if name == "list_calendar_events":
        return {"events": [{"title": "Existing meeting", "start": "14:00", "end": "15:00"}]}
    return {"error": f"Unknown tool: {name}"}
```

Each branch returns a dict, including the fallback for an unrecognized name, and C converts that dict with `json.dumps(result)` before it goes to Claude.